Yusuf, a network administrator, notices that Claude Code refused to listen to a WebSocket on an internal staging machine from his home setup. He assumes the same block protects office laptops, which send their traffic through the company proxy.

The refusal comes from the Monitor tool's WebSocket watches. Claude Code denies any URL pointing at a private, link-local, or cloud-metadata address. Hostnames that the local machine resolves to such an address are denied as well.

His assumption about the office is wrong. Behind a proxy, Claude Code doesn't check the address that the proxy finds, so a watch can reach a private, link-local, or cloud-metadata address unless the proxy blocks it. If Yusuf wants those destinations closed to office laptops, he has to block them at the proxy.